Per-user config for the Claude for Office add-in might sit in DynamoDB, Postgres, a YAML file or some other system, and only the customer knows which. For this reason Claude, when scaffolding the bootstrap handler that serves this config, is instructed to ask about the customer's source of truth instead of guessing. It marks the spot for the lookup with `// TODO: look up config for oid`, where `oid` is the user's object ID. The instruction, which regards the lookup as the customer's business logic, comes from the `/claude-for-msft-365-install:bootstrap` command.